How does a session get the credentials for the MCP servers listed on its agent? In Claude Managed Agents (beta), those credentials sit in vaults, which are stores of authentication for MCP server URLs, and the session attaches them as it is created. More than one vault is allowed on a single session. A Java program using the Anthropic SDK makes the attachment on `SessionCreateParams.builder()`, where the method is named `addVaultId` and its argument is the vault's ID:

```java
.addVaultId(vault.id())
```